# Worked example: planning a Foundry SDK upgrade from 0.5.0 to 1.2.0

A developer maintains a TypeScript service built on the Anthropic Foundry SDK. The service moved to version 0.5.0 when that release added the model `claude-sonnet-5-5` on 2026-09-28, and it has stayed there. The developer now wants message threads and also wants a build script to import the SDK's `package.json`.

**Step 1: match each goal to a release.** Message threads received API support in version 1.1.0 (2026-10-22). Importing `package.json` from each package became supported in version 1.2.0 (2026-12-09). The later of the two sets the target, so the service has to reach 1.2.0.

**Step 2: look for breaking changes on the path.** Version 1.0.0 (2026-10-21) sits between the current version and the target. It added support for the new API version `2026-10-21`, and that change was flagged as breaking. The developer gives this step its own round of testing.

**Step 3: look for changes in behavior.** Version 0.6.0 (2026-10-14) introduced native OpenTelemetry tracing in the client. This service registers a global tracer provider, so after the upgrade the SDK will create spans with it, and they will be exported with the service's other traces. Requests will also get trace context headers from the global propagator. The developer keeps the tracing and notes that passing `openTelemetry: false` to the client or setting `ANTHROPIC_OPEN_TELEMETRY=false` disables it.

**Result.** The plan is to upgrade to 1.2.0, test against the breaking 1.0.0 change, and then start on message threads.